A research pivot should be justified with "it's more interesting", and not only with "it works". That case appears on the last of three pages, beside the selected strategy, new direction, communication approach and timeline. The first page describes the obstacle, its root cause, the original plan and current capability, while the second works through the three inversion strategies. Anthropic's Bio-Research plugin produces this document, the Problem Inversion Analysis, as the output of its Problem Inversion Strategies reference.